**Tagging a Claude project from the shell**

To give the tag key `foo` the value `x` on a project from a terminal, set `CLAUDE_PROJECT_ID` to the project's ID and `ANTHROPIC_API_KEY` to an organization-level Admin API key scoped `write:project_tags`, then run:

```bash
curl https://api.anthropic.com/v1/organizations/apps/projects/$CLAUDE_PROJECT_ID/tags \
    -H 'Content-Type: application/json' \
    -H 'anthropic-version: 2026-10-21' \
    -H 'anthropic-beta: ce-project-tags-2026-10-09' \
    -H "Authorization: Bearer $ANTHROPIC_API_KEY" \
    -d '{"tags": {"foo": "x"}}'
```

The beta header is required, and omitting it produces a `404`. This command invokes Update Project Tags in the Admin API, available in beta to eligible Claude Enterprise organizations.